When a customer of an invoicing app reports a strange Claude-written payment reminder, the support engineer wants a random identifier on each outgoing call so it can be matched against the company's own logs. The team prefers a named class to an inline function.

The Anthropic PHP SDK supports class-based middleware, which is code that runs around each HTTP request. The class implements `Anthropic\Middleware`, and its `handle()` method takes its request and response types from `Psr\Http\Message`:

```php
use Anthropic\Middleware;
use Psr\Http\Message\RequestInterface;
use Psr\Http\Message\ResponseInterface;

final class TracingMiddleware implements Middleware
{
    public function handle(RequestInterface $request, \Closure $next): ResponseInterface
    {
        return $next($request->withHeader('x-trace-id', bin2hex(random_bytes(8))));
    }
}

$client = new Client(requestOptions: ['middleware' => [new TracingMiddleware()]]);
```

An instance goes into the `middleware` array when the client is built, and `$next` passes the modified request onward.